**Design note: the text handoff between Deepgram and Anthropic**

The Claude Cookbook's Python notebook of April 10, 2024, which prepares interview questions from a recording, has a clear boundary in its middle. On one side is Deepgram, an outside speech-to-text provider, which is the only service that receives the audio. On the other side is Anthropic, which receives a text transcript for Claude to analyze. A JSON file, `transcript.json`, links the two.

**What crosses the boundary.** A single string does. After `json.load` parses Deepgram's output, one lookup extracts the words:

```python
import json

with open("transcript.json") as file:
    data = json.load(file)
text = data["results"]["channels"][0]["alternatives"][0]["transcript"]
```

The rest of the JSON stays behind, and the recording is never part of the request to Anthropic.

**Inspecting the handoff.** Since the intermediate product is ordinary text, a person can read it before Claude does. The notebook offers a viewing step for that purpose: it opens the file named in its `OUTPUT` variable, which is set to `transcript.json`, breaks the transcript wherever a `"."` occurs, and prints every fragment with a period attached.

```python
for sentence in text.split("."):
    print(sentence + ".")
```

**Locating failures.** The split also shows where to look when something breaks. An error in the transcription cell arises before Anthropic is involved at all. For people who already have Deepgram accounts, the usual remedies lie on Deepgram's side: bring the `deepgram-sdk` installation up to date, or check how many credits the Deepgram account still holds.